**Building a chart parser on Claude. What protects the returned pixel positions from going out of sync with my image, both today and months from now?**

Use two safeguards together. First, resize each image yourself before upload to the size Claude would have chosen. This is the most reliable approach: the image you hold is the image Claude processes, so its pixel coordinates need no conversion.

Second, guard against the day your pipeline stops producing the right sizes. Add the optional `transformations` field to the image block in your Messages request:

```json
{
  "type": "image",
  "source": { "type": "base64", "media_type": "image/png", "data": "..." },
  "transformations": { "oversized_image": "error" }
}
```

With that setting, an image that would have been resized on the server is rejected instead.